**Our legal team keeps coming back with follow-ups on a single agreement. Which Claude feature fits that, and does it make repeat questions free?**

The Files API fits. You upload the document, say `contract.pdf`, one time and keep the `file_id`. Every later Messages API request refers to that same ID instead of uploading the PDF again. In Python, each request carries this block beside the question:

```python
{"type": "document", "source": {"type": "file", "file_id": uploaded.id}}
```

`uploaded` is what `client.files.upload(...)` returned. Repeat questions aren't free: upload, list and delete cost nothing, but file content used in messages is billed as input tokens. The file persists until you delete it or its optional expiry passes. You need Python SDK 0.124.0 or later, no beta header, and a platform other than Amazon Bedrock or Google Vertex AI.